**Where do fair value estimates and moat ratings come from in Claude?**

I'm fairly new to this setup. My portfolio manager asked me to pull a fair value estimate and a moat rating for a few names using Claude, and I went looking in Daloopa. Am I in the right place?

**Answer:** You want Morningstar for those. Claude for Financial Services reaches data providers through integrations known as Connectors, and the Morningstar Connector is the one that offers fair value estimates and economic moat ratings. It also provides investment research and Morningstar's proprietary analytical metrics. Daloopa serves a different need, namely SEC filings, financial statements and operational KPIs for public companies.